**Is there a way to let Claude drive my Chrome browser, like opening pages and reading what's on them?**

Yes. The Claude plugin marketplace lists an extension called Control Chrome, described as a way to "Control Google Chrome browser tabs, windows, and navigation." With it, Claude can interact with the Google Chrome browser in four ways: managing tabs, navigating, reading page content and automating the browser. Opening a page falls under navigation and is covered by its open_url tool, while reading what a page says is covered by get_page_content. The marketplace page for Control Chrome has an "Add to Claude" button for adding the extension.